**One store for pilot and production manifests**

Two manifests for the Claude Office add-in, one for a pilot and one for production, end up reading the same stored data when both point at `https://pivot.claude.ai`. What they have in common is the origin (scheme, host and port), and the embedded browser that Office uses looks up storage by that value. According to Anthropic's `claude-for-msft-365-install` plugin, giving the two manifests different identifiers does not separate them, because the storage path never includes the add-in's `<Id>`.